**Every test run wrote the same helper script**

While going through the eval runs for an Agent Skill, you might notice that each one built much the same utility on its own, perhaps code to parse data or to draw a chart. A helper rewritten independently in run after run is repeated work, and it indicates that the code should ship with the skill. The place to put it is inside the skill, in its `scripts/` directory.